**Q: Need to mock a successful session delete for unit tests. Status code and payload?**

For the beta Delete Session endpoint of the Claude API (`DELETE /v1/sessions/{session_id}`, which permanently removes a Managed Agents session), return HTTP 200 with a JSON body of this shape:

```json
{
  "id": "sesn_011CZkZAtmR3yMPDzynEDxu7",
  "session_id": "sesn_011CZkZAtmR3yMPDzynEDxu7",
  "type": "session_deleted"
}
```

Give `id` and `session_id` the same value, since both hold the deleted session's ID in a response like this. Write your assertions against `session_id` and `type`, because `id` is deprecated and `session_id` replaces it.